Zero matching events after a key exposure is not proof that nobody used the key. The Claude Compliance API leaves certain calls out of the Activity Feed even when they succeed. Whatever the search turns up, the exposed Compliance Access Key or Admin API key must be deleted at once, and the downstream credentials within its reach must be rotated. The search itself looks for the compromised key's activities of type `compliance_api_accessed`.